A QA tester pastes a made-up conversation identifier into the cookie of a travel chat app and wants to know which response counts as correct. The app is Anthropic's road trip planner quickstart, built on Claude Managed Agents, where the cookie holds a session ID.

Each route passes that ID through `ownedSession()` in `src/lib/client.ts`, which accepts only an ID that resolves, was created on the quickstart's planner agent, and is still live. When the ID fails, the stream, chat and interrupt routes answer 403. The `/api/session` route behaves differently: it starts a new trip instead of returning someone else's events. The tester should therefore expect a 403 from three routes and a fresh trip from the fourth. If the team adds a route, the README advises keeping `ownedSession()` in the path of anything that takes a session ID from a client.